**`getSubscriptionDetails` (Zoom Commerce API)**

The operation `getSubscriptionDetails` belongs to the Subscription tag of the Zoom Commerce API, as documented in `commerce.md` in the partner-built Zoom plugin of anthropics/knowledge-work-plugins. It gets the subscription details for a given subscription number. That number goes into the path, where `{subscriptionNumber}` stands as a placeholder, and the method is GET:

```http
GET https://api.zoom.us/v2/commerce/subscriptions/{subscriptionNumber}
```

Here `https://api.zoom.us/v2` is the base URL of the API.